**`ENOSPC` and `EDQUOT` fixes after a `claude -p` save failure**

The reason given in the `Claude Code could not save` error, printed after a non-interactive `claude -p` run, tells you what to do before your next run:

* `the disk is full (ENOSPC)`: free up space on the disk that holds your output file or the path shown in the message.
* `your disk quota is used up (EDQUOT)`: free up space or ask for a larger quota.